Filling the Claude API prompt cache does not call for a full answer, so the warming request asks for a single output token. It keeps the default `system` prompt, overrides `max_tokens` from 4096 to 1 on a deep copy of the arguments, and sends the context message alone. In the Claude Cookbook's Python notebook on speculative prompt caching (May 15, 2025, model `claude-sonnet-5-5`, client `AsyncAnthropic`), this logic is the function `sample_one_token`.

```python
messages = [initial_message]  # context marked with cache_control
args = copy.deepcopy(DEFAULT_CLIENT_ARGS)  # system prompt, max_tokens 4096
args["max_tokens"] = 1
await client.messages.create(messages=messages, model=MODEL, **args)
```